**Running HOMER on differentially accessible scATAC-seq peaks**

Once the significant differentially accessible peaks of a single-cell ATAC-seq analysis are saved as `significant_peaks.bed`, a single HOMER call carries out the motif analysis against `hg38`, uses `-size 200`, and names `motif_output/` as the output location:

```
findMotifsGenome.pl significant_peaks.bed hg38 motif_output/ -size 200
```

That line is the example in the PeakVI reference (`atac_peakvi.md`) of the scvi-tools skill in Anthropic's bio-research plugin, and the HOMER script it invokes is `findMotifsGenome.pl`.